The platform engineer for a hotel booking service is about to wipe the keys of a compromised MCP tunnel in Claude Enterprise. A security colleague asks to examine those keys later, and the engineer also remembers several backups and a certificate authority (CA) that the team deployed itself.

Decide what to keep before deleting anything. When your security team needs evidence, first place one copy of the stored credentials in encrypted offline storage, and keep that copy through the rest of the cleanup. Everything else goes on the deletion list, including your own CA if you deployed one and each other backup. Backups have a timing condition: delete any backup of these credentials when no install uses the CA. The booking service ends with the single offline evidence copy and none of the other backups.